**Who sets the speed: the request or the deployment**

Claude fast mode runs the same model with a faster inference configuration, producing up to 2.5x more output tokens per second at premium pricing. The Messages API offers it on all five platforms that carry the feature: the Claude API, Claude Models on Google Cloud (Anthropic managed), Claude Models on Google Cloud (Google managed), Microsoft Foundry (hosted on Azure) and Microsoft Foundry (hosted on Anthropic). Each platform supports its own set of models, and the platforms fall into two groups by how the speed is selected.

*The request sets the speed.* On the Claude API and both Google Cloud platforms, a Messages API call opts in by carrying `speed: "fast"`. The model ID is the ordinary one, so the caller can choose the speed separately for each request.

*The deployment sets the speed.* Microsoft Foundry gives fast mode its own model IDs, which end in `-fast`. The caller sends the request to a deployment of that fast mode model and leaves `speed` out. Claude Fable 5.2, for example, has the fast mode model ID `claude-fable-5-2-fast`.

The two Foundry hosting options follow the same rule but share no fast mode models:

| Foundry hosting | API | Status | Models |
| --- | --- | --- | --- |
| Hosted on Azure | Messages API | Available | Claude Opus 5.5 only |
| Hosted on Anthropic | Messages API | Available | Claude Fable 5.2, Claude Mythos 5.2 |

Code that adds `speed: "fast"` to every call therefore fits three of the five platforms. For Foundry, the same decision is expressed by the choice of deployment: a fast mode model's deployment for fast traffic, and a standard model's deployment for standard traffic.